**Prompting for some desktop tools and passing the rest (TypeScript)**

You may want a person consulted on selected tools only. In Claude's TypeScript SDK, where the computer toolset is in beta, keep those names in a `Set`, resolve to `true` for anything else, and return your own `askUser()` prompt for the listed ones. The cost is that a tool added later is unlisted, so it is approved unasked. `shown()` is your input-display helper and `MyDesktop` your desktop driver.

```typescript
import type { BetaComputerConfirmContext } from "@anthropic-ai/sdk/helpers/beta/toolsets";

const KEYBOARD = ["type", "key", "hold_key"];
const ASK_FIRST = new Set(KEYBOARD);

async function confirm(ctx: BetaComputerConfirmContext): Promise<boolean> {
  if (!ASK_FIRST.has(ctx.member)) return true;
  return askUser(`${ctx.member}: ${shown(ctx.input)}`);
}

const desktop = new MyDesktop(display, { confirm });
```

That function is the `confirm` option.